`sources` is a top-level object in the example response of the Claude Tag Update Slack Workspace endpoint (`POST /v1/organizations/claude_tag/slack_workspaces/{id}`, beta, Claude API). It has one entry per setting: `enabled`, `environment_id`, `guest_policy`, `instructions`, `model` and `reply_mode`. Each is shown with a `slack_channel_id` and the type `slack_channel`. The `instructions` entry is an array of such objects, and the other five are single objects.

```json
"enabled": {"slack_channel_id": "slack_channel_id", "type": "slack_channel"},
"instructions": [
  {"slack_channel_id": "slack_channel_id", "type": "slack_channel"}
]
```